**Batch requests never appear in Claude API traces, right? I assumed only live calls get spans.**

That assumption is wrong. The December 10, 2026 release notes stated that the Claude API emits `anthropic.messages.create` spans for the requests in a Message Batch, at the time it processes them.

Two consequences are worth planning for. A large batch can send many spans. And with Full content, the destination setting that exports request content, those spans include the prompts and replies of the batch's requests.

You can opt out for an individual batch. When you send the request that creates the batch, include a `traceparent` header with the sampled flag off, and the spans for that batch are turned off.